**Memory management best practices: a four-item checklist**

The best practices for Claude Managed Agents memory stores (beta) address the limit of 10,000 memories per store. They help keep a store well below that number and make recovery graceful if it is reached.

1. Use small stores, each focused on one purpose.
2. Condense or prune content before the store is full.
3. Attach a fresh store once the old one has grown beyond its useful scope.
4. Grant `read_write` access only to sessions that really add memories.